The list inside `Input should be 'running', 'completed' or 'failed'` is the complete set of values for `status` on a `tool_result` block in the Claude Messages API. This 400 `invalid_request_error` means that a block's `status`, the field that async tools use, holds something outside that set. Replace it with `"running"`, `"completed"` or `"failed"`. The API returns the error before it calls Claude.

```json
{
  "type": "tool_result",
  "tool_use_id": "<id of the call>",
  "status": "completed",
  "content": [{"type": "text", "text": "All 40 files were indexed."}]
}
```